**Q: I assumed Nimbus Land bills in US dollars. Is that right? And where do the apps actually run?**

No, the currency is Canadian. The Claude marketplace listing for Nimbus Land describes it as app hosting "on servers in Canada, priced in CAD," where CAD means Canadian dollars. An app that Claude deploys through the Nimbus Land plugin therefore runs on Canadian servers, by the listing's account. The trial for new accounts uses the same currency: it lasts 14 days and includes $10 CAD of usage.